**Continuing, resuming and storing sessions in the Python Agent SDK**

To pick up the most recent conversation, a Python Agent SDK program sets `continue_conversation`, which is `False` unless changed. To resume a particular session, it passes the ID as `resume`. Related settings are `session_id`, `fork_session` (off by default), `resume_session_at`, `resume_drops_turn` and `enable_file_checkpointing` (also off by default). A `session_store` can be supplied, alongside `session_store_flush`, preset to `"batched"`, and `load_timeout_ms`, preset to `60_000`. All of these are fields of `ClaudeAgentOptions`.

```python
options = ClaudeAgentOptions(continue_conversation=True)
```